**Telling a compaction what to keep in a Ruby tool run**

When a summary must preserve particular details, such as URLs gathered during a search, supply `instructions` in a hash with `type: :summarize`. The hash has the shape that `messages.create` accepts for `compaction:`. In the Anthropic Ruby SDK's beta tool runner, with `betas: ["compact-2026-09-04"]` set, it goes to `#compact_before_next_turn`. Two calls made before the compaction happens don't queue two compactions, because the later one takes the place of the earlier.

```ruby
config = {type: :summarize, instructions: "Keep the page URLs found so far."}
runner.compact_before_next_turn(config)
```